**Q: I review differentiated math plans for my department. In plans from Anthropic's `k12-lesson-differentiation` skill, what should I expect on the "Grounded in prerequisite" line if no standard code could be found?**

Expect a plain-language description of the prerequisite concept. The skill's math reference says the teacher plan's "Grounded in prerequisite" line must never be left blank or generic, because "a concept-level description is always achievable even when a standard code is not." The line must also reflect which path of the skill's fallback chain was taken. The three paths are a Learning Commons Knowledge Graph lookup, a Common Core (CCSS) standard used as a proxy, and a concept-level description when no CCSS analog exists.